# Design note: serving Claude Code from an internal npm mirror

**Context.** Our developers install packages through a corporate npm mirror, and we want Claude Code to install through it as well.

**How the package is built.** `@anthropic-ai/claude-code` is a meta package. The native binary comes separately, as a per-platform optional dependency such as `@anthropic-ai/claude-code-darwin-arm64`. The `claude` command starts out as a placeholder script, which the meta package's postinstall step replaces with the downloaded binary. If the download doesn't happen, or if postinstall is skipped, developers are left with the placeholder.

**Decision.** The mirror carries the meta package plus all eight `@anthropic-ai/claude-code-*` platform packages. A registry that lacks platform packages is one of the known reasons the native binary is not found after an npm install, so mirroring the meta package alone is not enough. Prebuilt binaries are published for these platforms:

1. `darwin-arm64`
2. `darwin-x64`
3. `linux-x64`
4. `linux-arm64`
5. `linux-x64-musl`
6. `linux-arm64-musl`
7. `win32-x64`
8. `win32-arm64`

**Out of scope.** Claude Code ships no binary for platforms outside that list, so no mirror configuration can add support for them. FreeBSD is one such case: the Claude Code installer reports it as unsupported. Before v2.1.205 the installer treated FreeBSD as Linux and downloaded a binary that couldn't run, which explains any older reports of FreeBSD machines that received a binary but could not start it.

**Support guidance.** When a developer reports a missing native binary, we first check that their platform is one of the eight and that its package is present on the mirror. We then check whether the download or the postinstall step was skipped on their machine.